# Annotated session: five refusals during one environment change

Marco wanted several Slack channels to use one environment, so he sent updates to `settings.environment_id` through the Claude Tag API (beta, Claude Enterprise organizations only). Each refusal carried a code in `error.details.error_code`.

**First attempt: `403`**

```text
this API takes a scoped API key that is bound at the organization level
```

The code was `organization_level_scoped_api_key_required`. His key wasn't an Enterprise Admin API key belonging to the whole organization, so he asked the primary owner for one.

**Second attempt: `403`, `api_key_scope_missing`**

Reads now worked because the new key held `read:claude_tag`. An update is a change, and a change needs `write:claude_tag`. He switched to a key with that scope.

**Third attempt: `404`**

```text
settings.environment_id: names no environment the organization can use
```

With `environment_not_found`, the channel ID in the path isn't the thing to fix. The setting named no environment or runner pool that the organization could use there, and Marco found a typo in the value.

**Fourth attempt: `400`**

```text
settings.environment_id: the environment is archived
```

The corrected ID pointed to an archived environment, which gives `environment_archived`. Naming an active environment let the update through.

**The last channel: `400`**

```text
settings.environment_id: this place runs on a restricted runner pool, which an organization owner changes in claude.ai
```

This channel, the "place" in the message, was already on a restricted runner pool, and the update would have moved it off. The code, `runner_pool_restricted`, also appears in the opposite case, when the setting names a restricted pool. An organization owner makes either move in claude.ai, so Marco handed that channel to one.